**Q: My Claude Code session started in the repo and later moved into its own worktree on a feature branch. If I fork now, where does the copy work, and does it build on my branch?**

The `/fork` copy, a new background session holding your conversation so far, starts back where your session was before it moved into the linked worktree. Unless it edits in place, it makes its code changes in a worktree of its own there.

Your branch stays checked out in your worktree. So when your worktree is on a branch, the instruction also tells a copy whose task builds on your work to base its new branch on yours. The confirmation line for this case ends with `runs in the origin tree`.